**"That setting requires the `thinking-binding-controls-2026-08-01` value"**

On Claude API models with preserved thinking, such as `claude-opus-5-5`, the 400 error about a thinking block bound to a different conversation gains a sentence when the request had no beta header:

```text
That setting requires the `thinking-binding-controls-2026-08-01` value in the `anthropic-beta` header.
```

Seeing it again after you add the header means the header never reached the API, possibly because a proxy or library removed it. A separate error ending in `block_binding: Extra inputs are not permitted` has the same cause, or indicates that thinking is off.